After editing the agency's login configuration for Claude for Government, Pavel usually signs out and tries to get back in, hoping that he made no typo. As a tenant admin, he has a more direct check.

Release 2026.09.16.1 added a Test sign-in button to the Single sign-on settings on the tenant portal's Identity and access page. It lets a tenant admin check their own sign-in through their identity provider, the service that verifies staff logins. Pavel opens that page and clicks Test sign-in.

Saving the settings also gained checks. For OIDC single sign-on, release 2026.09.16.1 added a check of the Issuer against what the identity provider publishes. For SAML single sign-on, release 2026.09.15.1 added more checks of the identity provider's signing certificate. Both run when the configuration is saved.